The finance operations lead at a manufacturer suspects that her analysts reach the company's connectors mainly from spreadsheets, not from email or slides. Her usage export, split by Claude product, shows just one Office row per connector, and she was about to survey the team by hand.

The detail is already in that row. In the beta Get Connector Usage response (`GET /v1/organizations/analytics/connectors`) grouped with `group_by[]=product`, Office activity appears as `office_agent`, and its per-surface breakdown is in the row's `office_metrics` object, which has `excel`, `outlook`, `powerpoint` and `word` entries:

```json
"office_metrics": {
  "excel": { "distinct_session_connector_used_count": 0 },
  "outlook": { "distinct_session_connector_used_count": 0 },
  "powerpoint": { "distinct_session_connector_used_count": 0 },
  "word": { "distinct_session_connector_used_count": 0 }
}
```

She compares `excel` with the other three entries. Access requires a Claude Enterprise plan and an API key with the `read:analytics` scope.